**Q: What happens when an agent's web settings disagree with the server-wide limits in self-hosted Claude Managed Agents? Does it matter whether the agent is new?**

Timing does matter. The server-wide limits are the `web_tools` settings: `web_tools.allowed_domains`, `web_tools.blocked_domains` and `web_tools.max_content_tokens`.

If you try to save an agent that conflicts with them, the server refuses. An example is an agent that lists a domain your allowed domains don't include.

An agent that already exists and conflicts with the limits needs action from you: update it so that it fits before you start any sessions with it.